Candle makers use a small web tool that answers quick questions about wax and returns fragrance quantities as a bare figure for a form field. It runs on Claude Opus 5.6, tuned for speed, and once in a while the figure is wrong.

The cause lies in the two lowest effort levels of adaptive thinking, the Claude API feature in which Claude determines whether to reason before it answers. At `low`, Claude does as little thinking as possible and skips it where speed matters most. At `medium`, the amount is moderate, and routine questions can go without any.

That skipping suits the quick wax questions. It has a known side effect, though: asked for only a number at `low` or `medium`, Claude Opus 5.6 occasionally skips steps and miscalculates. The prevention is to have the model work out the calculation, so the tool should stop requesting the figure alone.